A real estate listings site has config files that mention several Claude models collected over time. Before assembling a listing-description agent in the browser, its developer wants to know which of those names she can select.

The Claude Console's agent builder for Claude Managed Agents supports these Opus, Sonnet and Haiku models:

- Opus: `claude-opus-5-6`, `claude-opus-5-5`, `claude-opus-5`, `claude-opus-4-8`, `claude-opus-4-7`, `claude-opus-4-6`, `claude-opus-4-5-20251101`
- Sonnet: `claude-sonnet-5-6`, `claude-sonnet-5-5`, `claude-sonnet-5`, `claude-sonnet-4-6`
- Haiku: `claude-haiku-5-5`, `claude-haiku-4-5-20251001`

Two of the IDs end in a date, `claude-opus-4-5-20251101` and `claude-haiku-4-5-20251001`. Fable and Mythos models are supported as well. She makes her pick in the builder's Model and system prompt field. The builder is in beta on every model, and Managed Agents is in beta on the Claude API and Claude Platform on AWS.